**Telling an agent when to use a custom tool and what it accepts**

An agent deciding whether to call a custom tool is helped by a text that explains the tool's job, and the tool's expected input parameters are defined with JSON Schema. For a Managed Agents agent on Amazon Bedrock, the Anthropic Terraform provider takes each of these as a string on the `anthropic_beta_bedrock_agent` resource. The explanation shown to the agent is `tools.custom.description`, and the schema is `tools.custom.input_schema`.

```terraform
tools = [{
  custom = {
    description  = "Returns the weather for a city."
    input_schema = "{\"type\": \"object\"}"
    name         = "get_weather"
  }
}]
```